A bakery's operations coordinator, who has no data science training, needs an estimate of how many loaves will sell in the coming days. The statistical-analysis skill in Anthropic's Data Analyst plugin offers four straightforward forecasting methods meant for business analysts rather than data scientists. The naive forecast says tomorrow equals today, and it serves as a baseline. The seasonal naive forecast says tomorrow equals the same day last week or last year. A linear trend fits a line to historical data, and the skill limits it to clearly linear trends. A moving average forecast uses the trailing average as the prediction. She can start from the naive figure as her baseline, and if weekends always outsell weekdays, seasonal naive lets her forecast Saturday from last Saturday.